A developer evaluating a Claude podcast-transcript tagger changes into the claude-api skill's folder to run the report script, and the relative path to his results no longer resolves.

Two base locations are involved. The report builder scripts are relative to the skill's base directory, while the flow directory `.claude/hillclimb/<flow>/`, which holds the eval results, is relative to the project. He stays in the project and spells out the base directory instead of using `cd`:

```bash
R="<base directory>/shared/evals/report"
B="$R/build-report.mjs"; [ -f "$B" ] || B="$R/build-report-lite.mjs"
node "$B" .claude/hillclimb/<flow>/
```

`<base directory>` is the "Base directory for this skill" shown when the skill loaded. The second line picks the full builder, `build-report.mjs`, if it exists there and otherwise falls back to `build-report-lite.mjs`, which is always extracted. `bun` works in place of `node`.